Before a weekly meeting, an operations coordinator at a furniture maker has to pull together what customers ordered, what is running low, what has been bought, what is being built and what has gone out the door. He wonders whether one tool can reach all of those records. If the company uses the MRPeasy manufacturing ERP, the MRPeasy plugin for Claude covers them. Its read-only access spans customer orders, inventory and low stock, purchase orders, manufacturing orders, BOMs and routings, shipments, invoices and reports. The plugin reaches this data through MRPeasy's MCP server after the coordinator signs in with his MRPeasy account, and he sees only the records that his MRPeasy user rights allow.